Kenji Watanabe's parser for a sports-commentary generator looks for the request identifier inside the error object and keeps recording an empty value. The failing calls are raw HTTP requests to the Claude API with a bad value in the `anthropic-beta` header, the header that enables beta features.

The identifier sits one level up. For an invalid beta name, or a beta the organization lacks access to, the `400` body has three top-level keys: `type`, `error` and `request_id`.

```json
{
  "type": "error",
  "error": {
    "type": "invalid_request_error",
    "message": "Unexpected value(s) `invalid-beta-name` for the `anthropic-beta` header. Please consult our documentation at platform.claude.com/docs or try again without the header."
  },
  "request_id": "req_011CcnGfC9fELffo2EALu4Wd"
}
```

Kenji reads `request_id` from the root. The outer `type` is `error`, while the nested `error` object holds its own `type`, `invalid_request_error`, and the `message`.